**Setting any released Desktop option through the Claude apps gateway**

Gateway operators were once limited to 11 hand-listed keys for Desktop settings. That limit ended with Claude Code 2.1.232 on August 13, 2026, when every released Desktop setting became acceptable. A key that is unknown or invalid stops the gateway from booting, because Desktop's own schema is used for validation at boot. These settings go in the gateway's `desktop:` overlay.